Technical writer Elena asked Claude Code to research a browser standard and got back a cited report. One statement in it is marked unverified, and she is about to delete it from her notes as wrong.

That label doesn't mean the statement is false. Her report came from `/deep-research`, the built-in Claude Code workflow that searches the web from several angles and has verifier agents cross-check each claim. Claims that fail cross-checking are filtered out before the report reaches her. A separate case arises when the verifier agents can't check a claim at all, for example after a rate limit or an API error. The report then lists the claim as unverified instead of counting it as refuted.

Elena should read the marked statement as unchecked: it was neither confirmed nor disproved, so she can look into it before she uses or discards it.